Agentforce ADLC is a plugin listed in the Claude marketplace on claude.com. ADLC stands for Agent Development Life Cycle, and the plugin covers that cycle for Agentforce agents defined in `.agent` files. Its listing names seven activities that it handles for those files: author, discover, scaffold, deploy, test, secure and optimize. The `.agent` files hold Agentforce Agent Script.